The Claude Platform docs MCP server is the recommended way to read the current Claude Platform documentation. Its two main tools are `search_docs` and `get_doc`, and it also offers `get_navigation` and `get_api_endpoint`. An agent that finds `search_docs` and `get_doc` from this server available in its session should use them for documentation lookups in preference to fetching pages from platform.claude.com with a web fetch tool or `curl`.